**Quick rundown of the options and defaults for `ant beta:worker poll`?**

This `ant` CLI command runs the worker for a self-hosted Managed Agents sandbox. Its flags include:

- `--workdir`: the directory that tools operate in. Tool calls are sandboxed to it, and the default is `.`.
- `--environment-id`: the self-hosted environment, falling back to `ANTHROPIC_ENVIRONMENT_ID`.
- `--environment-key`: overrides the env var, and falls back to `ANTHROPIC_ENVIRONMENT_KEY` when omitted.
- `--on-work <script>`: runs your script per work item.
- `--max-idle`: defaults to `60s`.
- `--unrestricted-paths` and `--log-format`.

```sh
ant beta:worker poll --environment-id env_... --workdir /workspace
```

Run `ant beta:worker poll --help` for details on `--unrestricted-paths`, `--max-idle` and `--log-format`.